# Thirty days or six years? Sorting out Claude's retention figures

Two durations recur in Anthropic's retention rules, and each appears in two unrelated places.

| Duration | Applies to | Condition |
|---|---|---|
| 30 days | Conversation content for Covered Models on the Claude API | Required unless the organization qualifies to use those models with zero data retention (ZDR) |
| 30 days | Local session transcripts in the Compliance API | The organization has HIPAA readiness enabled |
| 6 years | Activity Feed data in the Compliance API | This is the feed's retention period |
| 6 years | Local session transcripts in the Compliance API | This is the default period |

The first row is an exception to a Claude API default. Prompts and Claude's outputs are otherwise not retained by default, and Covered Models are the models for which that default does not hold.

The other three rows belong to the Compliance API, whose data follows a retention model separate from the Legacy ZDR and HIPAA arrangements. Local sessions are those run on users' machines in apps such as Cowork and Claude Code, and their outcome depends on the organization:

- With ZDR in effect for a local session, the Compliance API does not capture it.
- With HIPAA readiness enabled, only Cowork and Claude Code local sessions are captured, and transcripts stay for 30 days.
- With a finite custom conversation retention period, set on the Data and privacy page under **Organization settings** in claude.ai, that period is used in place of the 6-year default.